"What's the plural of Museum?" a learner asks a German-practice app, forty seconds into a pause while an audio deck is still being generated.

With async tools on the Claude Messages API, a user message ends the hold. The application stops leaving the `wait` call unanswered, replies with an ordinary `tool_result`, and puts the learner's text last in the same message. The deck call stays running, so Anthropic recommends adding a space and then its instruction text to the end of the answer's `content`, which becomes:

```text
No news. The wait ended after 40 seconds. If a message from the user follows that you have not answered and it needs a tool call, make that call now. Otherwise write your reply in a response with no call, even if you can only say that the work is still running. Do not call wait in that response.
```

The first two sentences are the recommended answer when no late result is included and a call is still running. The addition is recommended only when a call stays running.